Two colleagues at a software company, a marketer named Aoife and a product manager named Samuel, both want an AI agent to help with the particular work of their roles. General examples are useful, but they are looking for guidance that speaks to their own fields.

In Claude Cowork, Anthropic's knowledge work agent, plugins are what Anthropic points to for this. The Claude Cowork product guide, published on June 5, 2026, explains how to use plugins for specific knowledge work, and Anthropic names marketing and product management as examples. Those are Aoife's and Samuel's areas, so the plugin material in the guide is the part for them to read. Anthropic lists plugins alongside workflows and habits as the things the guide shares for turning ideas into polished deliverables.